Before designing her own model comparison, Lerato, a data engineer, wants to see what a finished results table looks like. Claude Academy's demo eval, recorded in August 2026, offers one. It followed Meridian, a fictional engineering consultancy, whose single prompt pulled three fields from each of 50 project reports. A task counted as completed only when all three fields were right.

| Model | Completed | Run cost | Cost per completed task |
|---|---|---|---|
| Claude Haiku 4.5 | 42 of 50 | $0.0380 | $0.0009 |
| Claude Sonnet 5 | 50 of 50 | $0.0984 | $0.0020 |
| Claude Opus 5 | 50 of 50 | $0.2323 | $0.0046 |

Run cost is the sum of every call's cost, here at the rates listed in August 2026, and the last column divides it by completed tasks. Lerato can copy the layout but not the numbers: they were tied to that prompt and those cases, and results will differ on newer models.